**The NPI Registry Connector for Claude**

NPI stands for National Provider Identifier, and the US National Provider Identifier (NPI) Registry is the body of data that the NPI Registry Connector opens to Claude. In the Claude marketplace the connector appears under the shorter name "NPI Registry", at claude.com/marketplace/plugins/npi-registry. Its one-line summary reads "Access US National Provider Identifier (NPI) Registry", and an "Add to Claude" link sits beneath that line.

The marketplace listing also describes what the registry holds. By its account, the registry contains information about all HIPAA-covered healthcare providers in the United States. That description carries two qualifiers. One is geographic, since the providers are those in the United States. The other concerns which providers are included, namely those that are HIPAA-covered. Within those two limits the listing uses the word "all".

Three tools come with the connector, and each name begins with the prefix `npi_`:

- `npi_lookup`
- `npi_search`
- `npi_validate`

A reader of the listing therefore meets three similar names that refer to different things. The registry is the US collection of provider information, the NPI Registry Connector is what gives Claude access to it, and "NPI Registry" is the title of the connector's marketplace entry.